**Locked, full, missing or duplicate meetings in the Zoom Meeting SDK**

A locked conference (meeting) has to be unlocked by contacting the host, and the Zoom Meeting SDK reports it as 102015/103011. Reaching the attendee limit, for which the advice is to contact sales for more attendees, is 102010/103006. When the conference does not exist, the meeting number should be verified, and the code is 102006. When it already exists, a different meeting number is needed, and the code is 102004/103001. An invalid recurring meeting with no occurrence calls for verifying the recurrence and is code 4502. The Zoom plugin's Windows guide in anthropics/knowledge-work-plugins (v6.7.2.26830) gives these remedies.